**Installing and activating the local Microsoft 365 connector**

The local Microsoft 365 connector in Claude Desktop on 3P is a server that runs on the user's device and calls Microsoft Graph directly. That server is part of the Claude Desktop app, so a device needs no extra installation for it. Activation comes only from managed configuration, which an administrator sets up and deploys. Users cannot add the connector themselves.